**Where the Canopy project management app is specified**

A detailed description of a JIRA-like project management tool, covering what it should do (sprint, board, backlog and epic management, search, time tracking, import and export) and how it should look (colors, typography, spacing, component styling), was written for Anthropic's long-horizon coding agent demo at AWS re:Invent 2025. The application is called Canopy. Its specification is the file `prompts/canopy/BUILD_PLAN.md` in anthropics/riv2025-long-horizon-coding-agent-demo, an archived GitHub repository that receives no further updates, bug fixes or security patches.